# Calculation: What One More F1 Point Costs on Claude Managed Agents

Dividing a cost difference by a score difference shows where extra spending buys the most. The inputs come from Anthropic's internal defect-search benchmark, which looks for 130 planted defects in a corpus too large for one context window. Orchestrators, the agents that delegate corpus parts to subagents, ran at `high` effort. The per-point figures are rounded arithmetic on the benchmark's means.

**Step 1: better subagents.** Claude Opus 5.5 with Claude Haiku 5.5 subagents scored mean F1 0.677 for $47 USD per run. With Claude Sonnet 5.5 subagents it scored 0.831 for $139 USD. The extra $92 USD bought 15.4 points, about $6 USD each. Claude Haiku 5.5 subagents stayed low under other orchestrators too: 0.687 ($88 USD) with Claude Fable 5.1 and 0.716 ($85 USD) with Claude Fable 5.2.

**Step 2: drop delegation.** The $139 USD pairing was about level with Claude Opus 5.5 alone at `medium` for 31% less, and 7.1 points above Claude Sonnet 5.5 alone. Claude Opus 5.5 alone at `high` ($236 USD) scored 1.9 points more. The pairing cost 41% less, so each of those points cost about $51 USD.

**Step 3: the top model alone.** Claude Fable 5.2 alone, run before its release, led the benchmark: 0.866 at `low` ($357 USD), 0.877 at `medium` ($378 USD), and 0.909 at `high` ($563 USD). All three beat Claude Opus 5.5 alone at `medium` and `high`, at 1.5 to 2.8 times the cost.

**Step 4: price its delegation.** With Claude Sonnet 5.5 subagents ($165 USD), Claude Fable 5.2 scored 3.2, 4.3, and 7.5 points below those solo runs, for 54%, 56%, and 71% less. Against `high`, that is $398 USD for 7.5 points, near $53 USD each.